**Q: I'm new to the Compliance API. In remote session messages, some control events have `decision` set to null. Should I count null as a denial?**

Don't. The meaning of `decision` on a Control block (`type: "control"`) depends on the block's `subtype`. On a `permission_response`, the answer to a request for permission to call a tool, it is `allow`, `deny`, or null when the server cannot tell what the answer decided. On a `remote_tool_call`, a request that the server sent to the user's computer, it is `allow` when the request was sent as allowed, `deny` when the session reported that the call was declined, and otherwise null. Other events always have `decision` null. An `allow` in the "Retrieve remote session messages" response also does not prove that the call ran.